Subtitle editors at a film studio sometimes pause an agent that is checking timing across a whole series. Right after the pause, the tool's progress card flips to "Complete," although nobody has received a final answer.

The tool uses Claude Managed Agents (beta), where the agent can start workflow runs: background executions of a program that it wrote to run many agents. The card treats any `session.status_idle` with `stop_reason` `end_turn` as the finish. An `end_turn` idle that the tool's own `user.interrupt` caused doesn't count.

After interrupting, the tool should set a flag and ignore idles for completion purposes. It clears the flag when it next sends `user.message` or `user.define_outcome`, and only an idle that comes after that event can mark the work done. The other condition still applies: every run that the tool saw created must already have its `workflow_run.status_ended`.